**Q: What happened to Tabnine's business numbers after it added Claude?**

Conversions rose and churn fell. Anthropic's case study reports that Tabnine, an AI coding assistant, saw a 20% increase in free-to-paid user conversions after integrating Claude, meaning more free users became paying ones. It also saw a 20-30% decrease in monthly customer churn, the rate at which customers leave. Alongside those numbers, customers shared stories about Tabnine's impact with Brandon Jung, Tabnine's VP of Ecosystem, and his team, and they called the product best-in-class.